**`version.id`, `version.file.size_bytes` and `version.file.sha256`**

These three fields are available on each eligibility list version that the Anthropic Python SDK's beta method `client.beta.user_profiles.eligibility_lists.list(...)` returns in `page.data`. A platform offering Enterprise Frontier Safeguards (EFS) on Amazon Bedrock can print them like this:

```python
page = client.beta.user_profiles.eligibility_lists.list(
    policy="efs_edc_20261119",
    limit=1,
)

for version in page.data:
    print(version.id, version.file.size_bytes, version.file.sha256)
```

After downloading the list, the platform looks for its end customer in it, and the platform's Anthropic account team has a script for that lookup. An end customer who is missing from the list is a question for the same team.